**Inherited a sluggish service built on the Claude API. It has no tests and no eval. First step?**

Profile it. Read the code that calls the Claude API, along with any timing logs, and work out two things: what people are waiting for, and where the time goes. The wait might come from the number of calls, the delay before the first token, the amount of output, or work outside the model such as tool execution.

None of that needs an eval, which is a repeatable check of answer quality on your tasks. You can write the profile, list the options that fit and even draft proposed diffs without one. The missing eval limits what you may conclude: those diffs stay proposals, and none counts as a win until an eval shows quality held and a measurement shows the wait fell.